After each question in a pub-quiz app, Claude explains the correct answer. The screen fits two lines, so the front end cuts off the rest, and nobody has looked at the full replies in months. The developer's cost review has so far dealt only with prompts.

Output spend needs its own entry. A Claude API cost profile sizes it with two checks: how long the visible responses are, and what `max_tokens` is set to in the request code. For the quiz app, that means reading the raw replies before trimming and comparing their length with both the two lines players see and the configured `max_tokens`.

Visible text may not account for all output tokens, because a model default that runs thinking adds a hidden line item. Shortening needless output falls under output-token hygiene, a free win that comes before tradeoffs such as effort or model choice.